**Workload authorization grants: the December 8, 2026 beta**

Workload authorization grants launched in beta on December 8, 2026 for Claude Managed Agents on the Claude API. They formed part of agent identity. With a grant, an agent could call an MCP server protected by OAuth while acting as itself, and you had no secret to store for that connection. The beta was gated: using the grants required a request for access at https://claude.com/form/workload-authorization-grants.